The `k12-lesson-plan-creation` skill has Claude check its work before handover by reading the Claude Docs and Design artboards back against `lesson.json`, the lesson content file, and fixing any mismatch. Student pages should set the same tasks as the plan: the same number of tasks, with the same numbers, reading level and level of thinking. Everything a student page uses should be named in the materials list and in the phase that uses it. The exit ticket should read the same everywhere. Any figure or number line the plan mentions must be visible in the Doc or on the Teacher figures page.